**An old logo file that Claude can't open**

Gideon runs a small print shop. A customer sent a logo as an `.eps` file, and he asked Claude in Cowork to turn it into a PDF and then shrink a heavy brochure PDF, as it had done for him before. This time the usual method wasn't there.

Those jobs had relied on Ghostscript. Claude Desktop v6.6395.0 (2026-11-17) removed Ghostscript from Cowork. As a result, Claude can no longer convert or render `.eps` and `.ps` files there. It also can't run `gs`, `ps2pdf` or `pdf2ps`, for example to shrink a PDF.

Rewording the request won't bring those commands back. Gideon can convert the logo outside Cowork or ask the customer for another format, and he should take the three commands out of any saved instructions that tell Claude to use them.